**When a plausible answer fails against the reference**

Resource efficiency and cost-effectiveness may be real benefits of prompt engineering, yet an answer built on them received a failing grade. The reference answer expected something else: that a model can be adapted by supplying context in the prompt. Because the two texts discussed different advantages, the judge found them substantively different and returned `<is_correct>false</is_correct>`. Missing the reference's key point was enough to fail, whether or not the statements were valid. This verdict came from Claude 3.5 Sonnet in the recorded end-to-end evaluation of the Claude Cookbook guide "Retrieval augmented generation" (July 2, 2024).